**I assumed `tab_opened` was a log of every tab my browser spawned, so I've been adding the title and URL to each entry. Is that right?**

Both assumptions need correcting. In the Claude Messages API, a `tab_opened` entry in a `browser_state` block's `state_changes` covers only a tab that the browser toolset call opened and that is still open when the call ends. It is the creation delta of the `tabs` inventory rather than an event log. The entry carries nothing but `tab_id`. The `title` and `url` belong on the matching `tabs` entry, which must use the same `tab_id`.

```json
{
  "type": "browser_state",
  "tabs": [{"tab_id": "tab-2", "title": "Pricing", "url": "https://example.com/pricing", "active": true}],
  "state_changes": [{"type": "tab_opened", "tab_id": "tab-2"}]
}
```